**Getting to one caption buried in a group**

A museum educator needs to edit a caption that's grouped with a photo on a slide. Tab lands on the whole slide and seems to ignore everything on it.

That behavior is normal in Claude Slides and Claude Design, where things sit inside other things: objects are inside a slide, layers are inside an artboard, and a group holds its own objects. Tab reaches the slide, or an artboard's title, as a single stop. Return (Enter on Windows) goes in.

She presses Return on the slide, tabs to the group, and presses Return again. Tab and Shift+Tab move between things at the same level, so she tabs to the caption's text box and presses Return to edit it. On a slide, Tab doesn't leave the slide, so she uses Escape to finish editing and come back out.